**The `:1.0` tag on the Claude Code Dev Container Feature**

The version tag at the end of the feature reference, `:1.0` in the line below, pins the install script of the Claude Code Dev Container Feature, the component that installs Claude Code into a dev container.

```json
"ghcr.io/anthropics/devcontainer-features/claude-code:1.0": {}
```

It does not pin the Claude Code release. The feature installs the latest Claude Code, and by default Claude Code then auto-updates itself inside the container. Pinning the CLI version or disabling auto-update is a separate piece of configuration.